**What `claude plugin validate` reports about `relevance`**

When run on a Claude Code plugin marketplace, `claude plugin validate` reports errors and warnings on each `relevance` block, the object in `marketplace.json` that defines when a plugin is suggested. Among its checks, unknown keys under `relevance` or `relevance.signals` come back as warnings. A `relevance` value that isn't an object gets flagged. An entry in `signals.hosts` is rejected if it carries a scheme, a port, or a path.